# Migration memo: moving an existing custom tool to async tools

**Scope.** Our staging bot runs on Claude Managed Agents (beta, header `managed-agents-2026-04-01`) through the Anthropic Python SDK. It has one custom tool, meaning a tool that our own client code executes when the agent calls it.

**Why move.** Deploys are slow, and people often think of a second job after starting one. With async tools, a single session covers both: someone kicks off a deploy, asks for the release note, and can receive the draft before the deploy is over.

**What stays untouched.** The tool definition needs no edits. Its `"type": "custom"`, `name`, `description` and `input_schema` go into the agent exactly as they are:

```python
from anthropic import Anthropic

client = Anthropic()

agent = client.beta.agents.create(
    name="Release Agent",
    model="claude-opus-5-6",
    tools=[
        {
            "type": "custom",
            "name": "deploy",
            "description": "Deploy a Git branch to staging",
            "input_schema": {
                "type": "object",
                "properties": {
                    "branch": {"type": "string", "description": "Branch name"},
                },
                "required": ["branch"],
            },
        },
    ],
)
print(agent.id)
```

The call takes three things: a name, a model and a list of tools. Store the printed ID, which has the prefix `agent_`, because a session is created for a particular agent.

**What changes.** The switch for async tools belongs to session creation. Nobody should go looking for an async flag inside the `tools` entry.

**Limit to respect.** Our first client starts the deploy as soon as the `agent.custom_tool_use` event shows up, without inspecting the call's permission outcome. A client built that way is only suitable for tools on `always_allow`. A custom tool created through the API has that setting by default, so `deploy` qualifies today. If anyone moves the tool off `always_allow`, this client must not be used with it.